**`"Agent"` in `allowed_tools`**

`"Agent"` is the tool name that a Claude Agent SDK orchestrator lists in `allowed_tools` when it routes work to subagents, and it appears next to the orchestrator's MCP tools. In this Python configuration, `CLAUDE_MODEL` holds the model name, `policy_server` is an in-process MCP server offering `check_policy`, and `approver` and `escalator` are `AgentDefinition` objects.

```python
triage_options = ClaudeAgentOptions(
    model=CLAUDE_MODEL,
    system_prompt="Route each expense to the appropriate subagent. Delegate to approver if under limit, escalator if over.",
    mcp_servers={"expense": policy_server},
    allowed_tools=["Agent", "mcp__expense__check_policy"],
    agents={"approver": approver, "escalator": escalator},
    setting_sources=[],
    permission_mode="default",
)
```